**How to update a Claude Code mod for versions 2.1.301 and 2.1.302**

Mods in Claude Code, Anthropic's agentic coding tool, run hooks on events and can draw interface elements such as an `Input`. An author bringing a mod up to date can work through these steps.

1. **Review each `.catch` handler.** Version 2.1.301 changed a mod hook's `.catch` handler to run only when the hook throws or times out. Events raised beneath the hook's own calls skip that hook, and its `.catch` is not asked about them.

2. **Read the result of `$.env.set`.** As of 2.1.301 the call resolves with one of two shapes:

   ```
   {}
   { deny }
   ```

   The empty object arrives once the variable is set or unset. The `{ deny }` form means that the write was not made, and it says why.

3. **Use `rows` for text of several lines.** Version 2.1.301 added `rows` to a mod's `Input`, which produces a multi-line text field in the terminal. Enter submits. A new line comes from Shift+Enter or from a backslash typed before Enter.

4. **Size question-dialog content for each surface.** A tree drawn above the question dialog can hold Markdown and as many as 48 rows in VS Code and in the desktop and mobile apps, a 2.1.301 improvement. The terminal stays at 12 plain rows, so a tree meant for every surface has to fit that smaller limit.

5. **Note the cap on prompt and agent hooks.** A separate change in 2.1.302 applies to prompt and agent hooks: no more than 12 of one event run at a time, and the others wait their turn.